**I maintain the policy service that self-hosted Claude Managed Agents calls for authorization decisions. Will the questions it receives change if ops reverts to 0.18.0?**

Plan for whole-resource questions only. Releases 0.18.0 and earlier ask your own authorization service about an entire resource, such as a memory store, and never about its parts.

That matters for any rule that denies just a part. Since the old release never asks about the part, such a rule has no question to answer. Go through your rules and, wherever one denies only a piece of a resource, change it to deny the whole resource. Make the change before the rollback to 0.18.0 or earlier.